**The `pluginver_` prefix in a served-version request**

`pluginver_` starts every version ID that `POST /v1/organizations/plugins/{plugin_id}` (Claude Enterprise Plugins API) will accept as `served_version_id`. The body must have this form and contain nothing more:

```json
{"served_version_id": "pluginver_01Jd5sK2nQ8wE4rT6yU1iO3p"}
```

A `400` comes back when the value is `latest`, is `null`, lacks the prefix or is missing, and also when any other field is present. The prefix alone is not enough: an ID that does not identify one of this plugin's versions yields `404`. Valid IDs are listed by `GET /v1/organizations/plugins/{plugin_id}/versions`.